# Code review: counting passes from a security posture response (Python)

This function processes the parsed JSON from the Claude Compliance API call `GET /v1/compliance/organizations/{organization_id}/security_posture`. `expected_ids` is the team's own list of control IDs.

```python
def summarize(posture, expected_ids):
    failed = [c for c in posture["controls"] if c["rating"] == "failed"]
    passed = len(expected_ids) - len(failed)
    attested = [c for c in posture["controls"] if c["attestation"]]
    never_attested = [c for c in posture["controls"] if not c["attestation"]]
    return passed, attested, never_attested
```

**Subtraction overcounts passes.** The `controls` list is never empty and needs no pagination, but a control can lack an entry, for example when the organization cannot have the feature. A missing control is not a pass. `rating`, the overall result that follows from `status`, can also be `not_attested` (a manual control, which only a person can check, with no attestation in effect) or `descriptive` (unrated, including controls that do not apply or could not be read). Unknown ratings count as not passed. Note that `passed` includes automatic and manual controls with an accepted risk in effect.

**A present attestation may have lapsed.** Attestations are still returned after they stop being in effect. Only `state` `in_force` counts; `check_passing`, `review_due`, `setting_changed` and unknown values do not.

**`never_attested` claims too much.** `attestation` is null when nobody attested, but also when that kind is not enabled for the organization, while `status` is `descriptive`, `not_applicable` or `not_evaluated`, and when the stored kind is one the endpoint does not return. Such an unreturned attestation can also leave a control `failed` while the Security posture page shows Passed.

```python
def summarize(posture):
    controls = posture["controls"]
    passed = [c for c in controls if c["rating"] == "passed"]
    in_effect = [c for c in controls
                 if c["attestation"] and c["attestation"]["state"] == "in_force"]
    return passed, in_effect
```